Marta administers the AI agents at a company that sells accounting software. One morning she learns that her support triage agent had a high-risk session: it obeyed instructions that someone hid inside a ticket. She wants to know what happened and keep it from recurring.

Her agent runs on Claude Managed Agents, where risk detection flags agents and produces findings. An administrator works through a flag in four steps:

1. Open the findings, which are grouped by session.
2. Read the finding, including the evidence from the transcript.
3. Apply the fix, by hand or through Claude Code.
4. Update the agent's existing sessions, which keep the tools that they started with.

The first two steps show Marta what the agent did. The last two stop the behavior from happening again.